The rule at a landscaping franchise is simple: office staff with small Claude Enterprise caps may get more without discussion, while bigger caps need the controller's eye. The developer asks where that rule should live.

It belongs in the franchise's own code. An automated flow on the Spend Limits API (Claude Enterprise organizations only) has three stages: list pending increase requests, apply the organization's policy, and resolve each request by approving or denying it. The middle stage reads the current effective `amount` from each request's `spend_summary`, a decimal string in minor units such as cents:

```python
from decimal import Decimal

def route(current_amount):
    if current_amount is not None and Decimal(current_amount) < Decimal("20000"):
        return "auto-approve"
    return "manual review"
```

The threshold in this Python function is the franchise's choice. Listing requires `read:spend_limits` on the Enterprise Admin API key, and resolving requires `write:spend_limits`.